Some SMTP servers require sign-in and some don't, and a self-hosted Claude Managed Agents server handles both. Without sign-in, delete `username` from the `mail` block and leave the password unset. With sign-in, keep `username` in the settings file and supply the password through the server's environment. Providing only one of the two leaves the server unable to send email. The variable for the password is `CMA_MAIL__PASSWORD`, with two underscores after `MAIL`.